Claude Opus 5.6 costs $4 input and $20 output per million tokens, below the $5 and $25 charged for Claude Opus 4.8. Its reliable knowledge cutoff is October 2026, compared with January 2026. Both models have a 1M-token context window and 128K max output on the synchronous Messages API. Adaptive thinking, where the model decides how much to think, is always on in Claude Opus 5.6. Default effort on the Claude API is `medium` for Claude Opus 5.6 and `high` for Claude Opus 4.8.